**The three settings of `multiagent_20261001`**

The `multiagent_20261001` type of the `multiagent` block in Claude Managed Agents (beta) holds three settings, and each is enabled or disabled independently. Neither this type nor advisor models are available on Amazon Bedrock.

| Setting | What it turns on | Agent list | Default |
| --- | --- | --- | --- |
| `workflows` | Dynamic workflows, programs that run many agents | `workflows.predefined_agents`, up to 20 | Enabled |
| `subagents` | Delegation to listed agents and agents the agent defines itself | `subagents.predefined_agents`, up to 20 | Enabled |
| `advisor` | An advisor model the agent consults | None, set `model` | Disabled |